A product manager at a retail demand-planning assistant wants to paste Anthropic's roster of qualifying companies into the company-wide wiki once it arrives, so that everyone can browse it.

That roster is the eligibility list for Enterprise Frontier Safeguards (EFS) on Claude Platform, and it is confidential under the platform's Agreement with Anthropic. It is used only to check eligibility, and it is shared only with people inside the organization who need to see it for that work. A company-wide wiki doesn't fit those limits.

Access begins once the platform is approved and has accepted the EFS terms. The developers fetch the newest version with the same requests as for zero data retention (ZDR), download each version once, and store that version's ID.